Medkit, the first-place project in Anthropic's Built with Opus 4.7 hackathon, lets medical students practice diagnosing and treating simulated patients. Within an encounter, a student takes the medical history, orders labs, reads imaging, makes a diagnosis and prescribes treatment. When the encounter ends, an agentic grader assesses all of it. The grader's standard is the same published clinical guidelines that a board examiner would use.